# Four apps, four adjustments to Sign in with Claude

The basic redirect in Sign in with Claude, a beta feature whose behavior can change, fits a new visitor clicking a button on a website. These cases show where other apps depart from it.

**A desktop editor that waits for the result.** The editor opens the sign-in and holds until it finishes. The sign-in must be completed on the device that runs the editor, or someone else can be signed in as its user. Mobile and CLI apps that wait are under the same rule.

**A forum that greets members by name.** Requesting `openid email` yields identity and email address, shown for approval as **Confirm your identity** and **Share your email address**. The forum adds `profile` to get the name. The approval page doesn't ask for an organization for these scopes.

**A project tracker with existing accounts.** A logged-in user wants Claude as another login. The flow starts from a form here, not a link. If the tracker will need a new ID token later, it asks for a refresh token. If it wants the authorization URL's values kept out of the browser, it sends a pushed authorization request, which adds a request from its back end.

**A scheduling service with a client secret.** Apps that authenticate with a client assertion (a JWT from their identity provider) send `client_assertion` plus `client_assertion_type` set to `urn:ietf:params:oauth:client-assertion-type:jwt-bearer`. This service sends `client_secret` in place of both. A public client has no assertion and drops the two fields.